**Q: `jti` vs `delegating_jti` on Claude Code revocation events in the Compliance API. Same thing?**

They record two different operations in the `claude_code_credential_revoked` activity from `GET /v1/compliance/activities`, and the difference is whether the named credential was itself revoked.

- `jti` is the unique identifier of the revoked credential, stored in canonical form. It records a revocation of that credential together with its delegates.
- `delegating_jti` marks a chain revoke. Every credential delegated from the identified one was revoked, but the identified credential was not.

An identifier appearing under `delegating_jti` therefore shouldn't be counted as revoked by that event. Both fields are optional strings and can be null.